The terms went through at noon, and by one o'clock a developer at a construction-bid estimating company had moved "safeguards rollout" to "in progress". The product sends requests through Claude Models on Google Cloud (Anthropic managed) and serves contractors.

That status is premature. For Enterprise Frontier Safeguards (EFS), acceptance in the Verification Portal finishes only the first step. The second is to ask the Anthropic account team for the remaining setup steps, and those steps carry a condition: start them only after the team confirms that the organization can offer EFS to its customers. The same gate applies on Claude Platform on AWS.

Even with the remaining steps in hand, the developer waits for that confirmation. An accurate label for the ticket is "blocked on account team", and it changes when the team says the organization can offer EFS.